`effort` has a default value of `high` for Claude Sonnet 5, both on the Claude API and in Claude Code. The parameter steers how deep adaptive thinking goes, adaptive thinking being the mode where the model determines its own amount of thinking. The default takes effect when no level is specified, and developers are free to select a level separately for each workload.